**Zoom JWT to OAuth: what replaces the line that signs the token?**

A call that fetches one. The migration example in the Zoom plugin's authentication guide (Anthropic's knowledge-work-plugins repository) shows the before and after. The deprecated JWT pattern signed a token from a payload and the API secret, and the new pattern awaits a Server-to-Server OAuth token instead.

```javascript
// OLD (JWT - Deprecated)
const token = jwt.sign(payload, apiSecret);

// NEW (Server-to-Server OAuth)
const token = await getServerToServerToken();
```

The snippet shows only the call to `getServerToServerToken()`, not its body. For Server-to-Server OAuth, the same guide obtains access tokens with a POST to `https://zoom.us/oauth/token` using `grant_type=account_credentials` and the account ID, with the client ID and client secret sent as Basic authorization.